Two linked entries put an MCP (Model Context Protocol) server's tools in front of a Claude Managed Agents agent. One says where the server is, and the other opens its tools to the agent. The string `linear` ties them together in this agent definition:

```json
{"mcp_servers": [{"type": "url", "name": "linear", "url": "https://mcp.linear.app/mcp"}], "tools": [{"type": "mcp_toolset", "mcp_server_name": "linear"}]}
```

The first entry is the server declaration in `mcp_servers`. The second, inside `tools`, is the `mcp_toolset`, which points back to the server through `mcp_server_name`.